A loop that quits on receiving fewer entries than it requested can silently drop claude.ai projects or attachments from an export. In the Compliance API for Claude Enterprise, both the project list and the project attachment list may return a page shorter than `limit`, or a page with zero entries, in the middle of the result set. Page size therefore says nothing about completion. The client should keep requesting pages, passing `next_page` as `page`, and end the loop only once the `has_more` field comes back `false`.